**Q: My connector's tool does some slow processing after a file upload. How long will Claude wait for the answer on that final call?**

Respond well within 60 seconds. In the experimental `io.modelcontextprotocol/files` MCP extension, Claude calls your tool a second time after Anthropic's servers send the bytes to your storage. On that call, your server checks `requestState` (the string it issued on the first call), verifies the file, copies it out of staging, runs the tool, and returns the result. All of that has to fit in the window.

If Claude doesn't receive your response in 60 seconds, it can tell the user that it doesn't know whether the tool ran.